**Q: I'm porting queries to PostgreSQL from Snowflake. My understanding is that today's date drops the parentheses in PostgreSQL. Do I have that right, and what stays the same?**

You have it right. A table of common patterns in the SQL dialect reference of Anthropic's data-context-extractor skill compares BigQuery, Snowflake, PostgreSQL and Databricks:

```
                     BigQuery, Snowflake, Databricks   PostgreSQL
Current date         CURRENT_DATE()                    CURRENT_DATE
Current timestamp    CURRENT_TIMESTAMP()               NOW()
```

PostgreSQL differs on both rows, using `CURRENT_DATE` without parentheses and `NOW()` for the current timestamp. Several other operations carry over unchanged among all four dialects: string concatenation with `CONCAT()` or `||`, `COALESCE()`, `CASE WHEN`, and `COUNT(DISTINCT x)`.